`SDKContextUsageCategory` is the TypeScript Agent SDK type for one row of Claude Code's `/context` usage-by-category breakdown. Its `name` is the display name as `/context` prints it, such as `Messages`. Its `tokens` is the row's token count, which can be zero. Its `kind` says what the row represents. Classify rows by `kind`, not by `name`.

```typescript
type SDKContextUsageCategory = {
  name: string;
  tokens: number;
  kind: "used" | "free" | "buffer" | "deferred";
};
```